**Q: I just registered our bucket through the Claude API's beta External Storage endpoint and the call went through. That means Anthropic has already verified it, right?**

No, verification hasn't happened yet. Create External Storage registers a bucket that lives in your organization's own cloud account, and it saves the record with the status `pending_configuration`:

```
POST /v1/organizations/external_storage
```

The bucket is verified only when you activate it, which is a separate call:

```
POST /v1/organizations/external_storage/{external_storage_id}/activate
```

A successful create therefore tells you that the bucket was registered, not that it passed verification. Activation is the step that verifies pending External Storage and makes it available.